**`allowed_domains` on the Managed Agents web tools**

`allowed_domains` (`allowedDomains` in Java and PHP, `AllowedDomains` in C# and Go) is an allowlist of sites on a web tool in Claude Managed Agents (beta). Set it on both `web_fetch` and `web_search`, for every type of environment. On `web_fetch` the list is a security control, because any URL the agent fetches can carry data to the site it points to. List only the sites the agent needs there.